**GitHub event categories for Claude Code cloud scheduled tasks**

A GitHub trigger on a Claude Code cloud scheduled task (formerly called a routine) starts a new session when a matching event occurs on a connected repository. It offers three event categories: Pull request, Release, and Issue. Inside a category, you can select one specific action, such as `pull_request.opened`, or have the task react to every action in that category. The Claude GitHub App must be installed on the repository. Cloud scheduled tasks in Claude Code are in research preview and are available on Pro, Max, Ultra, Team, and Enterprise plans.